`callbackPort` is a field of the `oauth` object in a Model Context Protocol (MCP) server's JSON config for Claude Code. Set on its own in a `claude mcp add-json` command, it fixes only the OAuth callback port, and Claude Code registers the client automatically. Without a fixed port, Claude Code picks a random available one.

```bash
claude mcp add-json my-server \
  '{"type":"http","url":"https://mcp.example.com/mcp","oauth":{"callbackPort":8080}}'
```